The mode reminder in Claude's orchestration mode example is a mid-conversation system message telling the model that the mode is active. Orchestration mode makes fan-out to parallel subagents the default for substantive requests, and the reminder also sets a limit on it: trivial or conversational requests stay solo. In the Python example, which uses `claude-opus-5-6`, such requests are therefore expected to be handled by the main agent without subagents even while the mode remains on.